`oauth.skipIssuerMetadataValidation` is a per-server field in the MCP Inspector's catalog, its server list file. When `true`, the Inspector accepts authorization-server metadata whose `issuer` does not match the metadata's URL. Enabling it weakens a security check. The default is `false`, and `true` is the only value that the Inspector writes to the file.